Keeping the `@modelcontextprotocol/ext-apps` SDK maintained, handling versioning, working on capability negotiation and aligning with the protocol all fall under one line of work for MCP Apps, the interactive user interface extension of the Model Context Protocol (MCP). Ido Salomon (@idosal), Liad Yosef (@liady) and Olivier Chafik (@ochafik) champion it. In the MCP Apps Working Group charter, initial version 2026-05-21, this In Progress workstream is called specification and SDK evolution.